The Orla connector for Claude cannot move money. Payments, transfers, card details and fraud verdicts are not offered at the connector's address at all, and Orla's listing draws the conclusion that "there is nothing for it to be refused." Orla, the bookkeeping service behind the connector, does have those tools. It keeps them behind a separate door, with a human signature in front of them.